**Specialists run without an advisor**

A specialist agent that hits a difficult judgment call during delegated work has no stronger model to ask. In Claude Managed Agents, a beta enabled with `managed-agents-2026-04-01`, adding an advisor to a coordinator's `multiagent` roster does not give spawned specialists access to it, even though they appear in the same `agents` array. The ability to consult the advisor mid-turn belongs to a single thread in the session, the primary thread that spawns those specialists.